A design Skill in Claude, which packages design techniques and standards for reuse, can evaluate and enhance existing work, with Claude recreating the output by applying the Skill's techniques. A user can test the Skill with a comparison. One example prompt asks Claude to create a quarterly performance dashboard using the design elevation process and to show both the initial functional version and the elevated result, so the difference is visible.